**Quick check: the ActVox plugin for Claude connects to api.actvox.com, right?**

Yes, that is the address. The ActVox plugin, listed in the Claude marketplace, includes a connector that is itself named ActVox, and the listing describes it as "Connects to api.actvox.com". The connector appears first among the plugin's included items, ahead of its skills and slash commands. The plugin as a whole reads and updates a shared ActVox workspace from Claude, using the permissions you grant when you sign in. To test the link, the plugin's /actvox-status command checks the ActVox connection and changes no pages, tasks or comments.